Four platforms share the longest model list for per-message effort, the Messages API beta that changes Claude's effort level partway through a conversation. They are the Claude API, Claude Models on Google Cloud (Anthropic managed), Claude Models on Google Cloud (Google managed) and Microsoft Foundry (hosted on Anthropic). Their common list has ten models: Claude Fable 5.2, Claude Fable 5.1, Claude Mythos 5.2, Claude Mythos 5.1, Claude Opus 5.6, Claude Opus 5.5, Claude Opus 5, Claude Sonnet 5.6, Claude Sonnet 5.5 and Claude Haiku 5.5.